Who can edit a timed agent job, resume it from a pause, or trigger it by hand on a self-hosted Claude Managed Agents server? Administrator status isn't enough for those actions on someone else's job. It allows viewing, pausing and archiving any scheduled deployment on the server, regardless of who made it. Changes, unpausing and manual runs are reserved for the person or credential recorded as the scheduled deployment's creator.